A climbing gym keeps its Claude route-setting assistant's definition as a file in its repository and syncs it from the command line. The owner now wants a small admin page with a text box that saves new instructions straight to the live assistant.

That button would conflict with the existing workflow. The gym uses Claude Managed Agents (beta), and its agent, the persisted config, is managed with `ant apply` from the `ant` CLI. A text box calling `POST /v1/agents/{id}` would be an update made outside the files, and any such update makes the next `ant apply` refuse to run.

For an agent managed this way, a change has two steps: edit the agent's file, then run it again.

```bash
ant apply
```

The change bumps the agent's version. Running sessions keep their pinned version, and new unpinned sessions get the latest. The direct update call suits agents that `ant apply` does not manage.